Safety Case review under Enterprise Frontier Safeguards (EFS) falls to the customer's team when the customer holds their own bucket. Safety Cases are records in that bucket which the team can read, and they show part of the prompt and instruction text added by the platform, the business serving the customer with Claude. The platform's part is to send the customer's traffic through a workspace linked only to that customer.